**Q: I usually know which tables hold my data. I figure it helps to name them when I use the Data Analyst plugin's `/analyze`. Does it, and is there anything else I should do?**

It does help. The tips in the `/analyze` skill of Anthropic's Data Analyst plugin say that if you know the table names, mentioning them speeds up the process. The skill also advises being specific about time ranges, segments or metrics when possible. One of its examples names a time range and the breakdowns it wants:

```
/analyze What's causing the increase in support ticket volume over the past 3 months? Break down by category and priority.
```

The tips add that Claude may break complex questions into multiple queries.